**Q: We're still on Java 8 and load everything from the classpath. Version 2.63.0 of the Anthropic Java SDK is flagged as breaking. Do we have to stay on an older release?**

A: No. Version 2.63.0 (2026-09-15) did list a breaking change, but nothing changes if you use the SDK on the classpath, and that includes Java 8.

In that release, the Anthropic Java SDK began publishing its jars as JPMS (Java Platform Module System) modules, using a multi-release `module-info`. It also added module descriptors to the platform backend modules. Your classpath setup needs no migration for this.